Prosper Global's midline survey of its Claude pilot, which covered 13 teams at the humanitarian organization, found that time spent on tracked tasks fell by an average of 88%. Prosper Global also reported that more than 540 hours were saved in a single month, counted across 29 tracked tasks. Both results appear in the Claude for Nonprofits case study on the organization.